**Q: I run Claude Code both in my terminal and through the VS Code extension. I assumed each keeps its own login, so I could use my work account in one and my personal account in the other. Correct?**

Not correct: the Claude Code extension for VS Code and the Claude Code CLI, the command-line version, share one saved login. There aren't two separate logins to assign to two accounts, so treat the account you sign in with as the one both tools have saved. To confirm which account that is, type `/` in the prompt box at the bottom of the extension's chat panel and select **Status**. Select **Switch account** to sign in with another one.